**Giving every seller the same deck format**

When several sellers should produce territory reviews that look alike, one person's process can be packaged and passed to the rest, who then apply it to their own territories. Every recipient has to switch it on before running it for the first time. Claude offers this through sharing a skill, its term for stored instructions covering one task. The option requires a Team or Enterprise plan, and it is unavailable where the organization has skill sharing turned off.